**Q: I'm about to build my first agent on Claude. Is there a short list of what the good ones have in common?**

Yes. The Claude Academy course "Claude with Amazon Bedrock" names four qualities, drawn from studying two agents, Claude Code and Computer Use:

1. **Focused tool sets running in loops.** The agent has a few simple, well-defined tools and calls them repeatedly.
2. **Context gathered from the environment.** Tools let the agent read the current state of the system it works with.
3. **High-value tasks with low error costs.** The work is complex and knowledge-intensive, but a mistake won't cause major damage.
4. **Continuous evaluation.** You create evaluation criteria and keep testing the agent against real scenarios.

Claude Code and Computer Use are both designed around these principles of agent architecture.